A nonprofit's reporting tool asks Claude Opus 5.6 to turn yearly results into a webpage with graphics. The pages are correct but look sparse, and staff have been restyling them by hand before sending them to donors.

Claude Opus 5.6 keeps its work simple on visual tasks such as artifacts, webpages, and 3D scenes unless it's asked for more. A very short prompt changes that. Add it to the `user` message that requests the work:

```text
Make visuals look better.
```

In Anthropic's testing, the line improved most visuals, especially illustrations and graphics. It also used about 15–40 percent more output tokens and made requests take considerably longer. The developer might therefore append it for the final donor-facing page and leave it off quick internal drafts.